**Skills from this connector switch**

**Skills from this connector** is a per-connector switch for organizations using Claude Code. To reach it, open the connector in **Organization settings > Connectors**. Turning it off blocks the skills that the connector serves over the Model Context Protocol (MCP), including typed commands, meaning skills a user runs by typing a command. The connector's tools stay available.